**Where in a retrieved federation rule can I see what an identity is matched against?**

Look at the `match` object. A Claude API federation rule binds an external OIDC identity to Anthropic, and it evaluates match conditions and mints an OAuth access token for the resolved target. In the example response of the beta Get Federation Rule endpoint (`GET /v1/organizations/federation_rules/{federation_rule_id}`), `match` holds four keys: `audience`, `claims`, `condition` and `subject_prefix`.

```json
"match": {
  "audience": "audience",
  "claims": {
    "foo": "string"
  },
  "condition": "condition",
  "subject_prefix": "subject_prefix"
}
```

Three of the four appear as plain strings, while `claims` is a map of string values. The values shown are placeholders. Fetching the rule requires an `org:admin`-scoped OAuth access token, not an Admin API key.